A failed attempt to seed a Claude Managed Agents session leaves no half-built session behind. One bad event is enough for the API to refuse the entire create request, so the valid events beside it are not accepted either and there is no session to continue with. This all-or-nothing validation applies to the `initial_events` array, the events passed along with session creation.